The job scheduler at a laundry-pickup service retries anything that exits nonzero, then clears the working directory. A developer is about to add `axt-verify`, the verifier for Anthropic's Access Transparency transparency log (beta), under the same policy.

That policy does not suit it. Exit status `0` means nothing failed; not-logged events, and pending events in `run`, are reported rather than failed. Exit status `1` is a verification failure, to be treated as a security finding and not a transient error. The job should keep the state file and the output, and the team reports it to their Anthropic account representative or Anthropic support.

One cause needs ruling out first. If every new event fails because its inclusion proof does not reproduce the signed root hash, the installed release may not rebuild the log's newest leaf version. `axt-verify version` prints the release; leaf version `0x02` needs `v0.2.0` or later.